**Self-check quiz: account setup on Claude Platform on AWS**

Decide whether each statement about Claude Platform on AWS, the Claude API operated by Anthropic and accessed through an AWS account, is true or false.

**1. A fresh AWS account can already mint the token that the gateway sends to Anthropic.**
False. The gateway obtains a JWT by calling `sts:GetWebIdentityToken` server-side, and that capability, named outbound web identity federation, starts disabled on every AWS account. Until someone enables it, each request returns "Outbound web identity federation is disabled for your account". No setup error is more common.

**2. Each developer must enable federation separately.**
False. Running this once covers the whole AWS account:

```bash
aws iam enable-outbound-web-identity-federation
```

**3. The reply `[ERROR] (FeatureEnabled) ... already enabled` signals a problem.**
False. It reports that federation is already on. To verify the setting and retrieve the account's issuer URL, run `aws iam get-outbound-web-identity-federation-info`.

**4. "Sign-up failed: Failed to enable OutboundWebIdentityFederation" on first submit calls for another click on Continue.**
True. The IAM enablement may need a moment to take effect, so resubmitting in the AWS Console is the remedy.

**5. One workspace can span two AWS regions.**
False. A workspace, created from the AWS Console after account setup, is bound to a single region. Its ID appears in the **Workspaces** section of the AWS Console service page and under **Workspaces** in the Claude Console.

**6. "Signed in as a different account" means that the organization setup link is useless.**
False. Clicking **Log out and continue** reauthenticates the user with the email address entered during setup.